**Annotated shell session: three `ant messages create` commands**

The `ant` CLI sends Claude Messages API requests from a shell. This session grows from one message to several.

*Command 1: one message.*

```bash
ant messages create \
  --model claude-opus-5-6 \
  --max-tokens 1024 \
  --message '{"role": "user", "content": "Hello, Claude"}'
```

The Python SDK does the same after `import anthropic`:

```python
anthropic.Anthropic().messages.create(
    model="claude-opus-5-6",
    max_tokens=1024,
    messages=[{"role": "user", "content": "Hello, Claude"}],
)
```

Here `content` is a plain string, although a request may also give an array of blocks. The reply from Claude Opus 5.6 uses an array, for example `[{"type": "text", "text": "Hello!"}]`. Beside it sit `id` (such as `msg_01XFDUDYJgAACzvnptvVoYEL`), `type`, `role`, `model`, `stop_reason`, `stop_sequence` and `usage`.

*Command 2: several messages as flags.* Each message gets its own `--message` flag, in conversation order.

```bash
ant messages create \
  --model claude-opus-5-6 \
  --max-tokens 1024 \
  --message '{role: user, content: "Name a primary color."}' \
  --message '{role: assistant, content: "Red."}' \
  --message '{role: user, content: "Name another."}'
```

*Command 3: the same request as a YAML body.*

```bash
ant messages create <<'YAML'
model: claude-opus-5-6
max_tokens: 1024
messages:
  - role: user
    content: Name a primary color.
  - role: assistant
    content: Red.
  - role: user
    content: Name another.
YAML
```

*What to read afterward.* The `stop_reason` field carries values such as `end_turn`. A value of `max_tokens` means that the request's limit ended the response, as happens when `max_tokens` is `1` and the response stops after one token. The `usage` object gives two counts, `input_tokens` and `output_tokens`.